Someone who wants to create an agent or run a session on self-hosted Claude Managed Agents through a webpage can open the server's own address in a browser. Sign-in there goes through the identity provider of the organization hosting the server. Application code reaches the server with the SDK or the `ant` CLI, whereas this page is meant for people, and it is known as the console on your server.